A platform engineer at a pharmaceutical company has built an agent on Anthropic's API that watches for competitors' trial results. It works on her machine, but she wants someone else to host it, with long runs and a record of what it did.

Claude Managed Agents runs any agent built on Claude Platform, Anthropic's API, as a service hosted by Anthropic. It provides long-running sessions, scoped permissions that limit what the agent can access, and full execution tracing. Anthropic's Claude Science product guide lists platform and scientific computing teams as its primary users in life sciences. The guide's example resembles her project: a Literature Surveillance agent monitoring PubMed and ClinicalTrials.gov for competitive readouts across a portfolio, deployed as a managed service with scoped database access and audit tracing.